**From two crashes to `Done: success`**

An empty list makes `calculate_average` divide by zero, and `None` makes `get_user_name` raise a TypeError. Both functions live in `utils.py`:

```python
def calculate_average(numbers):
    total = 0
    for num in numbers:
        total += num
    return total / len(numbers)


def get_user_name(user):
    return user["name"].upper()
```

After a run, the file contains defensive code for empty lists and null users, and the terminal shows reasoning, tool calls and the last line `Done: success`, built from the result message's `subtype`. The program that read, analyzed and edited the file without manual intervention is the Claude Agent SDK quickstart agent (Python or TypeScript).